**What stops someone from publishing a fake MCP server under my company's name or my GitHub handle in the MCP Registry?**

Namespace authentication does. The MCP Registry (in preview) uses it to ensure servers come from the sources they claim. Server names are written in reverse DNS format, and the namespace at the front of the name is tied to a verified GitHub account or domain:

- `io.github.username/server` is tied to a GitHub account.
- `com.example/server` is tied to a domain.

Only the legitimate owner of that GitHub account or domain can publish servers under the matching namespace, so an impersonator couldn't publish under yours. The registry's Authentication guide describes the authentication methods.